**Q: Our prompts go to our own provider with Claude Desktop 3P, so telemetry to Anthropic starts switched off, correct?**

It starts switched on. In the Enterprise Admin Console, telemetry to Anthropic is on by default, while prompts, responses, and files go to your inference provider. The setting is on the **Telemetry & updates** page under **Organization settings > Desktop 3P**. That page also controls:

- Usage analytics
- OpenTelemetry export
- Update policy
- The relaunch window and re-check interval
- Audit log export

Usage analytics reports go to `api.anthropic.com`, the same host that devices need at every launch and while Claude Desktop runs.